**Hi! I maintain an older MCP tunnel setup and just want to grab the connection token from my terminal. Could you show me the curl command, and do I have to send any JSON?**

No JSON is needed. A call to the Claude Admin API's Reveal Tunnel Token endpoint is an empty `POST`, which is why the command sets `Content-Length: 0`. Put your tunnel's ID in `TUNNEL_ID` and your key in `ANTHROPIC_API_KEY`, then run:

```bash
curl https://api.anthropic.com/v1/organizations/tunnels/$TUNNEL_ID/reveal_token \
    -X POST \
    -H 'Content-Length: 0' \
    -H 'anthropic-version: 2026-10-21' \
    -H 'anthropic-beta: mcp-tunnels-2026-05-19' \
    -H "Authorization: Bearer $ANTHROPIC_API_KEY"
```

The token arrives in the response's `tunnel_token` field. This endpoint is deprecated: existing integrations keep working with that beta header and the `org:manage_tunnels` scope only during the migration window, and `/v1/tunnels` on the Claude API supersedes it.